No word from Anthropic yet on whether your platform must attribute Claude API requests per customer? Put the question to your account team, or to Anthropic support if you have no account team, and do the same when only part of your product is in doubt. What Anthropic has told you matters for end customers who neither receive zero data retention from you on certain models nor use an Anthropic program through your platform: once Anthropic says your platform must use them, those customers require user profiles.